Two kinds of work are kept apart in the command-line chatbot built in Claude Academy's course "Building with the Claude API": dealing with the person who is chatting, and operating on the documents. Anything involving the documents belongs to a custom Model Context Protocol (MCP) server. The user's side of the conversation belongs to the MCP client. Neither component works in isolation, since the client and the server talk to each other both ways, and together they are the two main parts of the system.